Each evening a food truck's point-of-sale backend, written in Ruby, builds a plain-text tally of the day's orders from its database. To get it to Claude, the developer has been writing the text to a temporary file just so there is something to upload.

The temporary file is unnecessary. The Claude Files API, reached through `client.files` in the Anthropic Ruby SDK (version 1.64.0 or later, no beta header), accepts content that is already in memory. Because the SDK uploads a plain `String` as the file's contents, the tally goes straight into `Anthropic::FilePart.new`. There is no path to take a name from, so the name is given with `filename:`.

```ruby
content = "Tacos: 84\nBurritos: 41\nLemonade: 57"

file = client.files.upload(
  file: Anthropic::FilePart.new(content, filename: "daily-orders.txt", content_type: "text/plain")
)
```

The `content_type:` of `"text/plain"` marks it as text.